The onboarding guide of Anthropic's archived riv2025-long-horizon-coding-agent-demo ranks ten files to read first, and the top four are Python. Priority 1 is `bedrock_entrypoint.py`, the orchestrator. Priority 2 is `claude_code.py`, about 2000 lines covering the agent session loop, the state machine and message construction. Priority 3 is `src/security.py`, the enforcement layer, which the guide says to understand "before touching anything else". Priority 4 is `src/config.py`, which holds constants: the model default, ports, bash command allowlists and blocked patterns.